An engineer at a ticketing company is writing error handling for a tool that updates key and bucket settings for Claude on Google Cloud's Agent Platform. Her first draft branches on HTTP status alone, and many different failures land in the same 400 branch.

The Claude API beta endpoint Update Google-Managed Project Data Controls, `POST /v1/organizations/providers/google/projects/{project_number}/data_controls`, reports its specific code in `error.details.error_code` of the response body, so her tool should read and log that field. The codes include:

- HTTP 400: `cmek_not_approved`, `storage_not_approved`, `key_profile_mismatch` and `organization_not_eligible`.
- HTTP 403: `sandbox_egress_restricted`.
- HTTP 503: `authorization_check_unavailable`.

Status alone is ambiguous for 403 too, since calling with an Admin API key also gets a `403` error. The endpoint can return the general HTTP errors as well, so she keeps a fallback branch that records the status and message for anything outside her list.